"Why does the screen go still whenever it searches the catalog?" a librarian asks the developer of a reading-recommendation kiosk. The agent's sentences type out nicely, but its calls to a catalog tool and to an MCP server produce no typing at all.

The kiosk uses event deltas, the beta preview feature of Claude Managed Agents that a stream connection enables with `event_deltas[]`. Previews are limited to assistant text on the thread that the connection is reading. Tool use, tool results and MCP results are never previewed, so deltas give an application no way to watch them being produced. No parameter value changes that: only `agent.message` and `agent.thinking` are accepted, and anything else returns a 400 error.

A simple "searching" indicator can fill the quiet stretch. If a subagent is writing text, its preview appears only on that subagent's own thread stream.